**Code sessions that start without synced skills or plugins**

Missing skills or plugins at the start of a Code session in Claude Desktop, even required plugins together with their hooks, can come from a sync key that is turned off. The 2026-11-24 release, v7.37095.0, made sessions usually omit whatever such a key syncs when it is `false` in Claude Code's managed settings. The two keys are `syncClaudeAiPlugins` and `syncClaudeAiSkills`. This synced content doesn't reach third-party deployments.

```json
{
  "syncClaudeAiSkills": false
}
```